The hierarchical CLAUDE.md approach in Claude Code, which layers a root context file with subdirectory files, has limits. Anthropic's May 14, 2026 article "How Claude Code works in large codebases" cautioned that there are edge cases where even this approach breaks down. It gave two examples: codebases with hundreds of thousands of folders and millions of files, and legacy systems on non-git version control. Anthropic said it would address those challenges in future installments of its Claude Code at scale series.